**Known gaps in Claude Tag API lists**

The lists in the Claude Tag API (beta, Claude Enterprise organizations only) omit some access and some channels. Bundle targets show only channels and workspaces, not attachments to Slack defaults or to a rule that covers many channels. Bundles that Claude Tag manages aren't listed. Channel lists hold only channels that are set up, and Enterprise Grid workspaces that aren't set up are missing too. A policy audit therefore includes a check in claude.ai.